**Switched Inference hooks to Shadow mode to try new file rules, and now denied prompts go through too. Expected?**

Yes. Shadow mode is the state where your AI security server keeps receiving what you chose to check and returning verdicts, but a deny blocks nothing. Inference hooks for Claude Enterprise have no shadow mode for files alone, so selecting it to trial file checks (beta) also stops prompts and tool calls from being blocked for as long as it's active.

The recommended habit is to write down your current **Mode** (**Allow the request** or **Block the request**) before changing it. When your server's records show that the file rules give the verdicts you intended, set **Mode** back to that value to resume blocking.